**The `context` field on a citations document block (Claude API)**

`context` is an optional string field on a document block in the Claude API's citations feature, which lets Claude point to the passages that support its answer. The field sits at the top level of the block, next to `type`, `source`, `title` and `citations`. Claude can draw on whatever `context` says when it composes a response, but it can never cite that text.

```python
document = {
    "type": "document",
    "source": {"type": "text", "media_type": "text/plain", "data": "Points expire 12 months after they are earned."},
    "title": "Loyalty Program Details",
    "context": "WARNING: This article has not been updated in 12 months.",
    "citations": {"enabled": True},
}
```